**Do wrapped MCP tools need a separate agent from the one using the built-in toolset?** *I was told it's one or the other.*

One agent can carry both. In Claude Managed Agents (beta), the `tools` array takes the built-in toolset entry, then one `custom` entry for each MCP tool your self-hosted worker will serve. The toolset's `configs` can disable individual built-in tools. In Python, with `custom_tools` holding your `"type": "custom"` declarations:

```python
agent = await client.beta.agents.create(
    name="Warehouse agent",
    model="claude-opus-5-6",
    tools=[
        {
            "type": "agent_toolset_20260401",
            "configs": [
                {"name": "web_search", "enabled": False},
                {"name": "web_fetch", "enabled": False},
            ],
        },
        *custom_tools,
    ],
)
```

Give each custom entry a `permission_policy`, since the default is `always_allow`. The array holds at most 256 entries, and the toolset counts as one.